**I ran `claude plugin disable --all` a while ago, and one of the built-in plugins is still off. How do I get it back, and will this happen again?**

Turn it back on with the following command, replacing `<name>` with the plugin's name:

```bash
claude plugin enable cc-plugin-<name>@builtin
```

It shouldn't happen again on Claude Code 2.1.353 or later. That release changed `claude plugin disable --all` to leave alone the built-in plugins that are on by default. The enable command is there for cases like yours, where an earlier run of the disable command turned one of those built-in plugins off.